Claude Sonnet 4.6 and Claude Opus 4.6 each have a context window of 1M tokens, as reported in the Claude Cookbook notebook on context engineering published March 20, 2026. The context window is the space that holds everything the model reads on a turn, including user messages, tool results and its own reasoning. With a window of this size, the notebook's research agent read its whole corpus and wrote a synthesis without hitting a hard wall.